**A conversation about authorizing subagents under `auto` (Claude Managed Agents)**

Two engineers were pairing on a Claude Managed Agents (beta) multiagent session in which a coordinator agent delegates file cleanup to a subagent. The subagent's tools used the `auto` permission, under which the server evaluates each call.

"The coordinator told the subagent to delete the old build folders," the newer engineer said. "That should count as my approval."

Her colleague disagreed. Under `auto`, he explained, what the coordinator writes to a subagent is not the client's intent. The client posts no messages in a subagent's thread, so nothing found there qualifies.

"Where do I state what I want, then?"

On the primary thread, which is the coordinator's. He named the two places that count: the text of a `user.message` event, and the description in a `user.define_outcome` event. If deleting build folders was part of the job, it belonged in one of those.

She drew a conclusion from this: anything she had not written on the primary thread would be ignored. He corrected that as well. Text elsewhere in the session is not intent, but the server can still read it, and it can influence a decision in either direction, including toward allowing a call.

"At least I will see a refusal when one happens," she said, pointing to her loop over the session stream.

That loop shows requests that need the client, he answered, such as an `auto` call with no determination that paused for approval, because those are cross-posted to the primary thread. A call that the server denies is not cross-posted. Its event and its error tool result exist only on the subagent's own thread stream, so finding denials means reading that stream.